**Q: The summaries in `claude agents` get cut off at the edge of my terminal. Do I have to open each whole conversation to read them?**

Usually not. Select a row and press `Space` to open the peek panel in Claude Code's agent view (research preview). It starts with the sentence the row clips, and which sentence depends on the state: the exact question for a session waiting on you, the result for a finished session, or the full status sentence for a working one. Any linked pull requests are listed next.

The panel is enough most of the time. Press `↑` and `↓` to peek at adjacent sessions without closing it, or `→` to attach, which enters the full conversation.